**QA checklist for Claude connector sign-up: anything about screen sizes?**

Add one item: test at small sizes. The pages that your connector's authorization server shows during sign-up with Claude, which is in beta, might open in a small browser window or in a phone's browser. Go through each page that a person can meet in the flow: your login page with its Claude button, the optional Continue with Claude page, your privacy policy and terms, any sign-up steps, and the permission screen. Confirm that each works at that size, including that the permission screen still shows the client's name, the `redirect_uri` host and the account's email address.